**Exact role string for encryption key setup on Claude Models on Google Cloud (Anthropic managed)?**

*Filing an access request and the form wants the identifier. I was going to write "Organization Admin".*

Organization Admin is the Claude Platform role. For Claude Models on Google Cloud (Anthropic managed), setting up customer-managed encryption keys (CMEK) takes the Claude Admin role, identified as:

```text
roles/claude.admin
```

CMEK means you create and control a key that Anthropic uses to encrypt certain data at rest. For this product, that key is held in Google Cloud KMS, so follow the Google Cloud KMS setup. The feature is optional, and your Anthropic account team turns it on for an eligible organization.